The `/enterprise-search:search` command in Anthropic's Enterprise Search plugin supports five filters: `from:`, `in:`, `after:`, `before:` and `type:`. The plugin searches several connected tools at once, such as chat, email and cloud storage, and its README says the filters are "applied intelligently across each source's native query syntax." One of the README's example queries includes `from:` and `after:`:

```
/enterprise-search:search from:sarah about:budget after:2025-01-01
```